Tier 7, the scheduled export contract, is the last rung of the seven-tier access ladder that the custom-connector skill in Anthropic's Claude for Manufacturing plugin uses to reach a plant's system. Its data is as fresh as the export cadence. The build cost is low, and the customer's IT maintains it. The ladder names two catches for this tier: it is not real-time, and it can silently stop running.